**Get project document metadata (Claude API compliance endpoint)**

`GET /v1/compliance/apps/projects/documents/{document_id}/metadata` is a compliance endpoint of the Claude API, named Get project document metadata. Given the ID of one project document, it responds with descriptive information about that document, including its filename, the project it belongs to, when it was created, its size and an MD5 hash. The content body is excluded from the response, so the document's text never comes back from this call.